Neither the plan output nor `ignore_changes` protects existing Claude Tag settings on a Terraform resource's first apply. The plan says that settings will be cleared but never shows what is stored, and `ignore_changes` has no effect on that apply. For a workspace resource, omitted settings are cleared in every case. For a channel resource, they're cleared if the channel was set up already. What does expose and preserve the values is importing the channel or workspace first. Claude Tag's API is in beta and available only to Claude Enterprise organizations.